**Starting Zoom's Device Authorization Flow**

Some devices, such as smart TVs and kiosks, have no browser, yet their apps still need a Zoom user's permission. Zoom's Device Authorization Flow handles this by letting the user authorize on a separate device such as a phone or computer. The OAuth flows guide in the partner-built Zoom plugin (in the anthropics/knowledge-work-plugins repository on GitHub) implements the flow in three steps. The device requests a device code, displays a user code and verification URL, and then polls the token endpoint until the user has authorized.

The first step is a POST to `https://zoom.us/oauth/devicecode`. Its form-encoded body carries `client_id`, and the plugin's example attaches no Authorization header.

```javascript
const requestDeviceCode = async () => {
  const response = await axios.post(
    'https://zoom.us/oauth/devicecode',
    qs.stringify({
      client_id: process.env.ZOOM_CLIENT_ID
    }),
    {
      headers: {
        'Content-Type': 'application/x-www-form-urlencoded'
      }
    }
  );

  return response.data;
};
```

Five fields come back: `device_code`, `user_code`, `verification_uri`, `expires_in` and `interval`. In the guide's sample response, `verification_uri` is `https://zoom.us/activate`, `expires_in` is 900 seconds (15 minutes), and `interval` is 5 seconds.

Step two puts two of those fields in front of the person: the `verification_uri` to visit and the short `user_code` to type there. Since the user does this on a phone or computer, the device itself needs no browser.

```javascript
const { device_code, user_code, verification_uri, interval } = await requestDeviceCode();

console.log(`\nGo to: ${verification_uri}`);
console.log(`Enter code: ${user_code}\n`);
```

The `device_code` and `interval` values are kept for step three, the polling.